A reader of an AI use case triage can tell where a citation originated from the tag beside it. One the user supplied reads `[user provided]`, and one found by web search reads `[web search — verify]`. A cite retrieved through a connected legal research tool carries `[Westlaw]`, `[EUR-Lex]`, `[regulator site]` or the MCP tool's name, while anything taken from the use case registry in the practice profile carries `[registry]`. These origin tags, separate from the tiers for model-knowledge citations, are set by the use-case-triage skill in the ai-governance-legal plugin of Anthropic's claude-for-legal repository.